**What file permissions does the account running a self-hosted Agent Proxy need? I'm locking down the box.**

Give that account read access to two groups of files. The first is every file that the proxy's settings name, such as the Agent Proxy key, the interception certificate authority (CA) file, and the listener certificate and key when you use them. The second is every `file:` path listed in the secrets file, if you have one, since the secrets file is optional. The proxy reads all of these, so none can be out of its reach.

The Agent Proxy key needs the tightest handling: keep it in a file that only the proxy's account can read.